**We get 300k-token batch outputs from Claude Opus 5 today. If we test other models, which ones offer the same thing?**

Eight other models support up to 300k output tokens on the Message Batches API with the `output-300k-2026-03-24` beta header:

- **Opus:** Claude Opus 5.5, Claude Opus 4.8, Claude Opus 4.7 and Claude Opus 4.6
- **Sonnet:** Claude Sonnet 5.5, Claude Sonnet 5 and Claude Sonnet 4.6
- **Haiku:** Claude Haiku 5.5

Check version numbers closely, since Claude Opus 5.5 and Claude Sonnet 5.5 appear among these eight while Claude Opus 5.6 and Claude Sonnet 5.6 do not. For every model named, the extended limit is a beta that applies to batch requests carrying the header, not to the synchronous Messages API.